**Design note: one call prep standard for a sales team in Claude Cowork**

**Goal.** Every rep on the team should enter calls with the same kind of prep, and managers should be able to read any sheet the same way.

**Base.** The team starts from the Sales plugin for Claude Cowork. Its scope covers prospecting, outreach, deal strategy, call prep, pipeline management and personalized messaging. It includes `/call-prep` and other deal-cycle skills, all intended as starting points.

**Stage 1: customize.** One rep produces a sheet, corrects it and then captures the result. Cowork allows two routes: tailoring the plugin skill with the rep's own practices and expertise, or saving the completed work as a new skill. A single prompt covers both:

```
Make what we've done in this task so far into a skill, or edit the /call-prep skill with my feedback.
```

After a few minutes of conversation, the skill runs with those standards from then on.

**Stage 2: automate.** The rep asks Claude for a scheduled task, or opens Scheduled in the sidebar, so the customized skill runs each morning:

```
Set up a scheduled task for every weekday at 7:30am: run /call-prep for each external meeting on today's calendar and write each sheet to the matching account's calls folder under Accounts.
```

**Stage 3: share.** By this point the customized `/call-prep` carries the team's discovery framework, its objection playbook and its sheet format. Sharing it with teammates delivers both parts of the goal: reps get matching prep, and managers get sheets that all read alike.